Twenty contacts is the dividing line for how a TRES Finance address book import is sent. Below that number, every GraphQL mutation that sets a name goes out in parallel, followed by every mutation that sets tags. Bigger files are limited to 10 parallel calls per batch so the API is not overwhelmed, and the user sees a progress update after every 25 contacts. These rules belong to `tres-import-contacts`, a skill in the TRES Finance plugin for Claude Code, which states that the API offers no bulk endpoint.